**Q: I've asked Claude to wrap its Python in `<code>` tags and it does. Is there a small function I can borrow to split the reply into the script and the write-up? I'd rather avoid regular expressions.**

The Claude Cookbook recipe "Using Haiku as a sub-agent" (March 13, 2024) has a Python helper built on plain string searching:

```python
def extract_code_and_response(response):
    start_tag = "<code>"
    end_tag = "</code>"
    start_index = response.find(start_tag)
    end_index = response.find(end_tag)
    if start_index != -1 and end_index != -1:
        code = response[start_index + len(start_tag) : end_index].strip()
        non_code_response = response[:start_index].strip()
        return code, non_code_response
    else:
        return None, response.strip()
```

Pass it Claude's response text as a string. It returns a pair: the code between the tags and the prose before the opening tag. When either tag is absent, you get `None` plus the whole stripped response.